**Shutting out specific connectors while allowing the rest in Claude for Government**

An administrator who has set **Member-added connectors** to **Any connector** may still want to keep particular connectors out of Claude Code. The kind of entry matters. A **Server name** entry is compared with the name given to the connector and not with the server behind it. A server URL entry also covers plugins' servers in Claude Desktop, from version 2.16120.0 onward. These entries go in **Blocked connectors**, under Integrations on the Claude for Government **Config** page, a list that starts with nothing in it.